Anyone choosing OAuth scopes for location work in Zoom Rooms will find two suffixes available for every operation, `:admin` and `:master`. "Get location settings", for instance, has `zoom_rooms:read:location_settings:admin` as well as `zoom_rooms:read:location_settings:master`. No endpoint in the group departs from this pairing, according to `granular-scopes.md` in the Zoom plugin for Claude (Anthropic's `knowledge-work-plugins` repository), where the group is headed Zoom Rooms Location.